**What is athletedata? I saw it in the Claude marketplace.**

It is a plugin listed in the Claude marketplace on claude.com, where it can be added to Claude. Its listing calls it "Your AI fitness coach inside Claude" and says it is meant for runners, cyclists, triathletes, HYROX athletes and strength athletes. The idea, as the listing describes it, is that athletedata links your fitness and health apps so Claude has one place to read your training and act on it, whether that means answering questions from your own numbers or building workouts and sending them to your watch.